A crossword-publishing app has a dispatcher that claims agent jobs and launches a separate container for each one. In an earlier prototype, where a single process did everything, nobody had to configure a per-session token. Now the developer asks who delivers it.

In Claude Managed Agents self-hosted sandboxes, Anthropic attaches a per-session `secret` to every claimed work item. It lets the worker post that session's events and use its attached memory stores. An in-process worker reads it straight from the work item, which explains the prototype.

The sandbox-per-session pattern leaves delivery to you. The dispatcher forwards the value into that session's container as `ANTHROPIC_WORK_SECRET`, which `EnvironmentWorker`'s `.handle_item()` (`.handleItem()` in TypeScript, `.HandleItem()` in Go) falls back to. Alternatively, pass it explicitly as `work_secret=`, `workSecret` or `WorkSecret`. Either way, only the sandbox for that session receives it, and it stays out of images, shared volumes and logs.